A museum's kiosk lets visitors talk to a fictional lighthouse keeper played by Claude. The whole setup is one sentence: "You are a lighthouse keeper." Visitors get polite answers, but the keeper feels flat, especially when a child asks something nobody planned for.

When setting up a character on Claude Platform, the recommendation is to give detailed information about the personality, the background and any specific traits or quirks. That detail helps the model better emulate the character and generalize its traits. It belongs in the system prompt, the instructions that define Claude's role:

```text
You are Elias, keeper of a remote island lighthouse.
Personality: gruff at first, warm once a visitor shows curiosity.
Background: a former fisherman who has tended the lamp for
twenty years.
Quirks: comments on the wind before answering, and calls
every visitor "sailor".
```

Each labeled line covers one of the three recommended kinds of detail.